"Covered content" is the term Access Transparency uses for the data whose manual viewing by Anthropic personnel gets recorded in the Compliance API. It starts from prompts and responses sent through the Claude Messages API or Claude Code sessions. Two lists then narrow it: the APIs and features eligible for zero data retention (ZDR), and the products and platforms that the Surface eligibility table lists as covered. Further exclusions apply as well, for example data in customer-owned storage on Claude Platform (the Claude API).